**`updatedInput` versus `updated_input` in an allow response**

To allow a tool call in Claude Code while changing its input, send the changed input as `updatedInput`. An allow that puts a different input in `updated_input` gets refused, a behavior introduced by version 2.1.359 on January 5, 2027. The rule applies to responses handled through the `--permission-prompt-tool` flag.